Calling `extra_field()` on request params attaches a parameter by name and value. It is part of the forward compatibility support in the Anthropic Rust SDK (in beta), which lets you use Claude API features that the SDK has no types for. In this example the method is applied to existing params, the result is bound again to `params`, and the request is sent as usual. The name `new_parameter` is a placeholder.

```rust
let params = params.extra_field("new_parameter", true);
let message = client.messages().create(params).await?;
```